**Claude Desktop restarting itself after ten idle minutes**

Ten minutes with no task running and no Claude window in use was enough for Claude Desktop on macOS or Windows to restart on its own and install a downloaded update. Third-party deployments received this faster installation in v4.23118.0, released 2026-11-05. An administrator could halt further downloads with `disableAutoUpdates`, although that key did not prevent an update that had already downloaded from installing.